Conversion is defined by the metrics-review skill, part of the product-management plugin in Anthropic's knowledge-work-plugins repository, as the percentage of users who move from one stage to the next. The skill names five common conversion funnels: visitor to signup, signup to activation (the key value moment), free to paid (trial conversion), trial to paid subscription, and monthly to annual plan.